**Two of our Claude Managed Agents sessions have no spending cap. One never had one, and on the other somebody cleared it yesterday. Updating a session is just a POST, so we can put a cap on both now, correct?**

Neither session can be capped now. Budgets in the Claude Managed Agents beta (`managed-agents-2026-04-01`) are create-only, so the session that started without a `budget` cannot be given one afterwards. The cleared session is in the same position, because posting `{"budget": null}` is one-way and a removed budget can never be re-added.

`POST /v1/sessions/$SESSION_ID` can change a cap that still exists or remove it, but it cannot introduce one. For capped work, include the budget when creating a session with `POST /v1/sessions`. Here "2500" cents is $25.00:

```json
"budget": { "type": "limit", "max_list_cost": { "amount": "2500", "currency": "USD" } }
```